**What's the trick for rewriting the latest tool results message without scanning the whole history?**

Keep a dict that mirrors it. Anthropic's Python tutorial for async tools on the Claude Messages API, where background calls can get more than one result, keys the latest results by `tool_use_id`:

```python
last_results: dict[str, ToolResultBlockParam] = {}


def add_response(content: list[ContentBlock]) -> None:
    if content:
        messages.append({"role": "assistant", "content": content})
        last_results.clear()


def add_results(results: list[ToolResultBlockParam]) -> None:
    if last_results:
        messages.pop()
    for result in results:
        last_results[result["tool_use_id"]] = result
    messages.append({"role": "user", "content": list(last_results.values())})
```

A non-empty response clears the dict, so the next results start a new `user` message. Entries still present mean that no response followed, so the old message is popped and rebuilt. Assigning by ID lets a newer result replace an older one. Both types come from `anthropic.types`.